Oksana runs a nightly script that calls `claude -p` with `/code-review` on Claude Opus 5.5, below `max` effort, and saves the output. She expected old bugs and minor issues to be filtered out, since Claude Code v2.1.347 and later hides them by default in such runs, yet a few keep appearing. She wants a way to tell why.

The reason is written in the output. A nit (a minor issue) or a pre-existing bug still appears when Claude marks it as a security problem or a violation of `REVIEW.md`, a rules file that the review follows. In a `claude -p` run with text or JSON output, Claude marks these findings in the reply text with a `category` of `security` or `review-md`. Oksana can have her script look for those two values to separate security problems from `REVIEW.md` violations.